A deployment script at a pharmacy-inventory startup builds one configuration file by joining a shared base with a per-environment fragment. Both pieces happened to define a section under the same name. Once the joined file reached the company's self-hosted Claude Managed Agents server, the log had a message with this text:

```text
a key is written twice
```

The message means that the server's settings file contains two sections with an identical name. The fix is to merge them: the developer gathers the settings from both into a single section, so the name appears once, and adjusts the script so that it stops producing the duplicate. A restart of the server follows the edit. On Docker Compose, `docker compose logs migrate cma-server` prints the log, which should be searched before any restart.